A prompt must be at least 512 tokens long before Claude Opus 5.5 can cache it. Reading cached tokens is billed at $0.20 per million on this model, compared with its $4 base input price. Writing them is priced by duration: $8 per million tokens for the 1-hour option and $5 per million for the 5-minute option. These rates and the threshold describe prompt caching on Claude Opus 5.5.